**I want Claude Code to do a nightly job, but my laptop is shut at night. I have an API key ready. What do I set up?**

Run `/schedule` in the Claude Code CLI. It sets up a cloud scheduled task that runs on a timer, which suits work that should happen while your laptop is closed. Your API key won't be enough here, though: `/schedule` needs a claude.ai login rather than an API key.

Take two precautions before you walk away. First, protect `main` with a GitHub branch rule that the task can't bypass. Second, watch the first few runs of any new task, and trust it unattended only after you have seen how it behaves.